**The developer+ role and vaults**

Developer+ is the role level in an API workspace that grants access to Claude Managed Agents (beta) vaults, the stores that hold credentials. Vaults are scoped to the workspace, so anyone there with that role can create a vault, attach one and read it. Reading covers metadata only. The secrets themselves are write-only, so members holding the role cannot read a stored value back.